Renaming fixes most of the broken imports that follow an upgrade of the `anthropic` Python SDK from 0.x to 1.x, such as changing `anthropic.Transport` to `httpx2.BaseTransport`. One pair of names is the exception, because 1.x offers nothing to rename them to. Code that depends on that pair needs more than a substitution before it runs on 1.x. The two names are `anthropic.HUMAN_PROMPT` and `anthropic.AI_PROMPT`.